**Q: I keep seeing "Origin" in the Claude marketplace. What is it, in a sentence or two?**

Origin is a plugin listed in the Claude marketplace on claude.com. Its tagline is "See what AI agents are doing across your endpoint fleet," where an endpoint fleet means the set of devices an organization runs. The listing says the plugin lets you see that agent activity without leaving Claude, so you put your questions in a Claude conversation instead of switching to another application. The marketplace page offers an "Add to Claude" button for installing it.